**Q: If I pick a known pattern like evaluator-optimizer for my Claude feature, do I get to skip the coding?**

No. Workflow patterns don't implement themselves, and you still have to write the actual code. A workflow is a predetermined series of calls to Claude, and a pattern is a repeatable recipe for arranging those calls.

What you gain is a proven starting point. The evaluator-optimizer, where a Producer creates output and a Grader sends feedback until it accepts the result, has worked well for other engineers. Starting from such a recipe can save you significant time and help you avoid common pitfalls that others have already solved.